Content that needs structure can lose it when a prompt clamps down hard on Markdown, and whether this happens depends on the Claude model. Before reusing a long set of rules against lists and emphasis, consider how much the model formats to begin with. Claude Fable 5.1 is already light on formatting, so the advice there is to remove the strict prompt or cut it down to a briefer rule.